**Q: How does the claude-for-legal triage skill size up the work of responding to a subpoena, and does it consider who pays?**

The burden analysis in the subpoena-triage skill of Anthropic's litigation-legal plugin looks at the custodians implicated, the systems to be searched and the time period covered. It then gives a rough volume estimate on a four-step scale: small, medium, large or extreme. Cost is part of the analysis too. The skill notes that third-party responders may have cost-shifting available, but it does not assume so. It says to check the forum's rule that it has Claude research first.